CrowdStrike Charlotte AI, an agentic security analyst powered by Claude, supports human-agent collaboration during investigations. Its Claude Marketplace listing describes a dynamic canvas in which analyst expertise is fused with autonomous reasoning. Analysts guide an investigation in real time by injecting context and setting priorities, which the listing says drives sharper, faster analysis.